A tester, Ingrid, reports that a colleague's Windows meeting assistant prints "sent" every time it posts to a Zoom meeting, even on runs where nothing shows up. She asks how the program could know whether a post went out.

In the Zoom Windows Meeting SDK, `IMeetingChatController::SendChatMsgTo(IChatMsgInfo*)` returns an `SDKError`, a result code for the call. The chat example in the partner-built Zoom plugin, which lives in Anthropic's knowledge-work-plugins repository, captures that value and treats `SDKERR_SUCCESS` as meaning the message was sent. In its `sendMessageToAll` function, any other value is written to the error stream along with the code itself. The assistant's confirmation line therefore belongs inside the success branch.

```cpp
SDKError err = g_chatController->SendChatMsgTo(msgInfo);
if (err == SDKERR_SUCCESS) {
    std::cout << "Message sent successfully" << std::endl;
} else {
    std::cerr << "Failed to send message: " << err << std::endl;
}
```